**Revising and distributing something Claude made for others**

A first draft from Claude can be refined in two ways before anyone else sees it: make the changes by hand, or describe them and let Claude apply them. Distribution also has two routes, a shared link or an export. These options apply to designs from Claude Design, decks from Claude Slides, and documents from Claude Docs. All three can be requested in the unified Claude experience, which combines chat and Cowork on Pro, Max, and Ultra plans and on Team and Enterprise plans where **Chat and Cowork unified** is enabled.